`/alts-brief`, a skill in Anthropic's Claude for Financial Advisors plugin, collects a fixed set of details for each alternative investment position a client holds. The descriptive details are the fund or product name, the manager, the strategy (PE, private credit, real estate, hedge fund and so on) and the structure, meaning a drawdown commitment or an evergreen/interval fund. The figures are the commitment amount, called-to-date and NAV (net asset value), each with its own as-of date, along with the unfunded commitment that remains.